When an in-house legal team wants to see how a vendor's AI agreement measures up to its own positions, term by term, with redlines proposed and gaps marked for escalation, the AI Governance plugin in Anthropic's claude-for-legal repository has a command for the job. A lawyer still reviews, verifies and decides, since what comes back is a draft. The user names the vendor or supplies the file after `/ai-governance-legal:vendor-ai-review`. The plugin's README demonstrates this with a file called `openai-terms.pdf`:

```
/ai-governance-legal:vendor-ai-review openai-terms.pdf
```